**Q: I know Safari lacks virtual backgrounds in the Zoom Video SDK, but I can still offer background blur there, right? Anything else Safari-specific?**

Blur won't work as the fallback. The troubleshooting guide in the Zoom plugin for Claude says that virtual background is not supported on Safari and advises using an alternative, noting that blur is not available. It lists two more Safari issues for the Video SDK on the web. Screen sharing requires macOS 15+, and the suggested way around that requirement is to use Chrome or Firefox. Some audio issues also occur on Safari, and the guide addresses them by enabling the option `patchJsMedia: true`.